**One loud failure and two quiet ones: structured results with Claude API citations**

Developers who want machine-readable results from Claude together with citations (pointers to supporting passages in their documents) can go wrong in three ways. Only one of them produces an error.

| Attempt | What the API does | How you find out |
| --- | --- | --- |
| Citations plus structured outputs | Rejects the request | 400 error |
| Citations plus a JSON-only prompt | Accepts the request | Citations might be few or absent |
| Citations plus a one-line-per-field prompt | Accepts the request | Your own check on each field |

**The rejection.** Structured outputs constrain the reply to a strict JSON schema, while citations need their blocks interleaved with text. The two can't coexist. The 400 arrives when the request includes `output_config.format`, or the deprecated `output_format`, and citations are enabled on any user-provided document. Both `document` blocks and `search_result` blocks count. The conflict doesn't extend to prompt caching, token counting or batch processing, which all work with citations.

**The missing evidence.** Removing the schema and writing "Return only a JSON object, no other text" gets past the error but not the problem. In either a system prompt or a user prompt, that instruction yields a successful request whose response might contain few citations or none. A monitor that watches status codes would see nothing wrong.

**The gap in a good approach.** The recommended route is to prompt the model, for example `claude-opus-5-6`, for one cited "field: value" line per field and to build the structured record in application code. Even here the API promises neither a value nor a citation for every field. Parsing should therefore end with a test that each requested field has a value and at least one citation.